**Running Claude's tool calls yourself in Ruby**

A program that executes each tool call on its own has to detect the request, find its details, run the function and report the outcome. With the Anthropic Ruby SDK, a `stop_reason` of `:tool_use` signals the request, and the details sit in an `Anthropic::Models::ToolUseBlock` within the message content. Executing the logic and returning a `tool_result` so the conversation continues are your responsibility. This approach is called manual tool handling, and it uses `client.messages.create`, here with `GetWeather`, a subclass of `Anthropic::BaseTool`.

```ruby
message = client.messages.create(
  model: "claude-sonnet-5-6",
  max_tokens: 1024,
  messages: [{role: :user, content: "What's the weather in San Francisco, CA?"}],
  tools: [GetWeather.new]
)

tool = message.content.grep(Anthropic::Models::ToolUseBlock).first if message.stop_reason == :tool_use
```